**One vault, two `wag` credentials, same MCP URL, different tenants. Is that how you handle prod and sandbox?**

Split them up. For workload authorization grants in Claude Managed Agents (beta, by request), each account behind a shared server URL gets its own `wag` credential in its own vault, with `aud_tenant` naming the account. The production credential looks like this with the `ant` CLI:

```bash
ant beta:vaults:credentials create \
  --vault-id vlt_011CZkZDLs7fYzm1hXNPeRjv \
  --display-name Tickets \
  --auth '{type: wag, mcp_server_url: "https://mcp.example.com/mcp", aud_tenant: "acme-prod"}'
```

Run the command again with a second vault's ID and `acme-sandbox`. When creating a session, reference only the vault of the account you want. A session uses one credential for each server URL, so the vault you reference is what selects the account.